**Q: Custom search server for Claude Desktop on 3P: what response format, and what limits?**

For the built-in `websearch` server with `provider: "custom"` in Claude Desktop on third-party (3P), your server has 15 seconds to reply. The status must be 2xx, and the body must be JSON in this shape:

```json
{"results": [{"title": "...", "url": "...", "snippet": "..."}]}
```

Three limits apply to what comes back. A result that has no `url` is dropped. No more than 10 results are used. Each `snippet` is cut at 1,000 characters, or at 600 characters in versions before Claude Desktop 20.10192.0. If some of your devices run an older version, text past the first 600 characters of a snippet is lost on them.